`ask_caisey` is the tool through which Claude puts questions to CAISey, CAIS's assistant, in Anthropic's Claude for Financial Advisors plugin. For the onboarding example shown to a new advisor, the plugin's rules tell Claude to send one question through it, word for word:

> What is an interval fund, and how do its repurchase windows work?

The rules also say to leave out `session_id` on this call, so that the question opens a thread of its own.